**The `default` permission mode and its Manual label**

`default` is one of the permission modes in Claude Code, the values that set a session's baseline approval behavior. Its on-screen name differs from its value: the CLI, the VS Code and JetBrains extensions, and the desktop app all label it Manual. Claude Code also accepts `manual` as an alias, so `manual` and `default` refer to the same mode.